A public health statistician has entered the one-time code in her browser, approved the request, and switched back to Claude Desktop. Her old chats have not appeared, and she wants to see what is coming over before anything is added.

Signing in to Claude for Government Web (the web app) is only one step of the import. The remaining ones happen in Claude Desktop's import dialog and include a review:

1. Check that the email address shown is your work address.
2. Click **Fetch export** and wait for the download to finish.
3. Click **Continue** and review what will be added.
4. Click **Import**.

The import can take a few minutes. When it finishes, the dialog reports what it brought over, and she clicks **Done**.